**`Task(agent_type)` in agent frontmatter**

`Task(agent_type)` is a syntax for the "tools" frontmatter of a Claude Code agent. Support for it was added in version 2.1.33, released February 6, 2026. It restricts which sub-agents can be spawned, with `agent_type` standing for the type of sub-agent being named.

```yaml
tools: Task(agent_type)
```